Model, token limit and messages are set request by request in a Claude Message Batch (Messages API requests processed asynchronously), so a Java developer might expect to declare beta features in the same place. They are declared one level up, for the batch. Each request's `BatchCreateParams.Request.Params` stays free of beta names, and the outer `BatchCreateParams` builder from `com.anthropic.models.beta.messages.batches` carries them. The method that records a beta name on that outer builder is `.addBeta(...)`.